An instructional coach is reviewing a set of leveled civics worksheets and needs to decide which differences between versions are legitimate and which water the lesson down.

Rule R6 in the social studies reference of Anthropic's `k12-lesson-differentiation` skill draws that line for the below, at and above tiers that Claude produces.

Four things can differ between tiers:
- the reading complexity of the text provided
- the scaffolds (supports such as organizers) on the worksheet
- optional teacher-provided supports during conferring
- the extension or reflection prompt

Three things should not differ:
- the essential question being investigated
- the historical, geographic or civic phenomenon under study
- the type of disciplinary thinking required

The last item comes with a specific warning not to downgrade the thinking type for below-level students. A worksheet with easier text fits the rule, while one that assigns the below-level group a lesser kind of thinking breaks it.